**`created_at` and `updated_at` on an RBAC Role**

`created_at` and `updated_at` are string fields on an RBAC Role object in the Claude API's beta RBAC Roles API, which is available to Claude Enterprise organizations only. Both hold RFC 3339 datetime strings. `created_at` indicates when the role was created, and `updated_at` indicates when it was last updated.

```json
{
  "created_at": "2024-10-30T23:58:27.427722Z",
  "updated_at": "2024-10-30T23:58:27.427722Z"
}
```